One large document and a series of questions about it make a typical document analysis workflow on the Claude API. Every question travels with the same document, so Claude would otherwise tokenize it, create embeddings and add context afresh for each request. Saving that work after the first question and reusing it for the rest brings faster responses and lower costs. Workflows of this shape are among the best fits for prompt caching.